`high`, `xhigh` and `max` form the upper range of effort, the setting that governs adaptive thinking (Claude's own per-request choice of whether and how long to reason) on Claude Platform.

- `high`: Claude thinks on most requests that gain from it, and goes deep on complex ones.
- `xhigh`: Claude thinks more readily and more deeply than at `high`, which suits long exploration.
- `max`: Claude thinks the most readily and the most deeply, and nothing but `max_tokens` caps the length.